A neighbourhood association president chairs a noisy online meeting. She needs to silence everyone at the start, unmute one speaker, remove a disruptive guest, appoint a helper, and hand over control when she leaves early. The meeting app uses the Zoom Video SDK for Web.

The Zoom plugin's Video SDK reference splits these host controls across two objects. Audio controls live on the media stream, while removal and role changes live on the client.

```javascript
const stream = client.getMediaStream();

await stream.muteAllAudio();
await stream.muteAudio(userId);
await stream.unmuteAudio(userId);

await client.removeUser(userId);   // host only
await client.makeManager(userId);  // make co-host
await client.makeHost(userId);     // transfer host
```

`removeUser` is marked host only. The co-host method is named `makeManager`, so that is the call for appointing her helper, and `makeHost` transfers the host role itself.